Instant access to an expert network, directly in Claude, is what one plugin in the Claude marketplace says it provides. Its listing calls that network the world's largest and sums up the offer with the tagline "Expert intelligence, instantly in your workflow". The plugin making this claim is GLG, whose page is found at claude.com/marketplace/plugins/glg.